**Design note: a raw HTTP layer for endpoint-scoped Claude betas**

Certain Claude beta APIs are scoped to specific endpoints, and each request to them must carry a feature-specific value in the `anthropic-beta` header. A service that sends raw HTTP has to supply that value. A service built on a client SDK's `client.beta` namespace does not, as the SDK picks and adds the correct header per endpoint.

For the raw case, the layer can look up the value by endpoint:

| Claude API endpoints | Feature | Required value |
| --- | --- | --- |
| `/v1/tunnels` | MCP tunnels | `mcp-tunnels-2026-06-22` |
| `/v1/agents`, `/v1/sessions`, `/v1/environments` | Claude Managed Agents | `managed-agents-2026-04-01` |
| `/v1/memory_stores` and sub-resources | Agent memory | `agent-memory-2026-07-22` |

Three constraints shape the design.

1. The lookup must replace values on memory store calls. Appending `agent-memory-2026-07-22` to a default of `managed-agents-2026-04-01` puts both on one request, and the memory store endpoints answer that with a `400` error.
2. The lookup needs the platform as well as the path. Claude Managed Agents for Amazon Bedrock expects `managed-agents-2026-04-01` on its memory store endpoints, which differs from the last row of the table.
3. These APIs are betas, so the table should be easy to edit. Beta features may change in breaking ways with notice, and they may be deprecated or removed. Capacity and deployment planning should also allow for different rate limits or pricing, and for regions where a beta is not offered.